**I keep seeing Claude IDs for Bedrock that start with `global.` or `us.`. What are those, and do I need one?**

Those are inference profile IDs, and they're what you pass when calling a Claude model on Amazon Bedrock's `bedrock-runtime` endpoint. An inference profile ID is the base model ID with a prefix in front of it, such as `global.` or `us.`:

```text
global.anthropic.claude-opus-5-5
```

Here the base ID is `anthropic.claude-opus-5-5` and `global.` is the prefix. Models from before the Claude 4.6 generation need one as well: a dated ID like `anthropic.claude-haiku-4-5-20251001-v1:0` gets a prefix added before you call it. Prefixes are listed per model in the API model IDs table for Claude on Amazon Bedrock (`bedrock-runtime`), so check that table for your model.